**Q: Our service has to follow several Zoom meetings at the same time over RTMS. What's the pattern for that in Node?**

The RTMS SDK quickstart in the partner-built Zoom plugin describes a class-based approach for applications that need multiple concurrent connections. With the `@zoom/rtms` SDK, you call `rtms.Client.initialize()` once, create a `new rtms.Client()` for each connection, give each client its own data callbacks, and join each one to a different meeting by passing that meeting's payload to `join`.

```javascript
import rtms from "@zoom/rtms";

rtms.Client.initialize();

const client1 = new rtms.Client();
const client2 = new rtms.Client();

client1.onTranscriptData((data, ts, meta) => {
  console.log(`[Meeting 1] ${meta.userName}: ${data.toString('utf8')}`);
});

client2.onTranscriptData((data, ts, meta) => {
  console.log(`[Meeting 2] ${meta.userName}: ${data.toString('utf8')}`);
});

client1.join(meeting1Payload);
client2.join(meeting2Payload);
```

Because each client has its own callback, the two transcripts are labelled separately in the log.